# Worked example: uploading a Skill and reading what comes back

A developer has a folder, `financial_skill`, containing a `SKILL.md` file, and uploads it to the Claude API as a custom Agent Skill with the Python SDK:

```python
import anthropic
from anthropic.lib import files_from_dir

client = anthropic.Anthropic()

skill = client.skills.create(
    files=files_from_dir("financial_skill"),
)
print(skill.id)
```

No beta header is involved, because the Skills API has left beta. An older integration that sends `skills-2025-10-02` continues to work and continues to receive the beta response shapes; moving off it is optional, and dropping the header is what switches the shapes.

**Layout.** Without the header, `SKILL.md` is allowed at the root of the upload. The beta demands a top-level directory named the same as the Skill's `name`. Both layouts end up with identical stored paths.

**Label.** The call supplies no label, so `display_name` is derived from the `name` in `SKILL.md`. This field holds up to 255 characters and need not be unique. Its beta counterpart, `display_title`, stops at 64 characters and is unique within a workspace.

**Origin.** The `source` field is an object, for instance `{"type": "custom"}`, and the example catalog value is `"anthropic_example"`. Under the beta header, `source` is a bare string, either `"custom"` or `"anthropic"`.

**Types.** Responses use four types: `Skill`, `SkillVersion`, `DeletedSkill` and `DeletedSkillVersion`. The beta has one type per operation, among them `CreateSkillResponse` and `GetSkillResponse`. Version objects also lose the beta's `directory` field, whose value always matches the Skill's `name`.